**Who judges whether generated code does what was asked**

Suppose a prompt evaluation has Claude write Python, JSON, or regex, and a code grader already checks that the output has the right format and parses. Something still has to judge whether the response addresses what the user asked for and whether the code is accurate. That criterion is called task following, and in an evaluation with both graders it is assigned to the model grader.